Seeing your own mounted input, such as `data.csv`, among a session's files is expected in Claude Managed Agents (beta). A listing scoped to the session holds two kinds of entry: files the agent produced and files you mounted. Code that fetches results should therefore test every entry before downloading it, and the property to test is `downloadable`. With the TypeScript SDK, the guard goes first in the loop over `files.data`:

```typescript
const files = await client.beta.files.list({
  scope_id: session.id,
  betas: ["managed-agents-2026-04-01"],
});
for (const f of files.data) {
  if (!f.downloadable) continue;
  await client.beta.files.download(f.id);
}
```